Before filing a ticket with the cloud team, the builder of a Claude-based meeting-minutes tool wants to know precisely what to request. She has been asked to make an encryption key in Google Cloud for Claude to use, and her account currently has only narrow rights.

Her goal is customer-managed encryption keys (CMEK) with Google Cloud KMS, in which her organization creates the key and grants Anthropic access to it. The ticket should ask for two things. First, the Cloud KMS API has to be turned on. Second, she needs permission to create key rings and keys and to set IAM policy on them. The role `roles/cloudkms.admin` covers this, and an equivalent set of permissions works as well.

The IAM policy permission matters separately from key creation, since granting Anthropic's service account its roles means adding bindings to the key's IAM policy.